An ecologist notices that Claude seems to know she works on wetlands and prefers short answers. She would like a full inventory of what it has on her, along with where each piece originated.

The simplest way to see what Claude remembers is to ask it in a chat. This prompt does the job:

```
What do you know about me that I didn't tell you in this conversation? List everything. For each item, tell me where it comes from: your memory, my standing instructions, or somewhere else. If your memory is turned off, tell me that.
```

The prompt separates Claude's memory, meaning the notes Claude takes and brings into later chats, from her standing instructions and from other origins. Its last line covers the case where memory is off. She can then read the memory herself in Settings and edit it there.